**When raising a user's limit doesn't unblock them**

An admin of a Claude apps gateway raises a user's own spend limit in answer to a request, and it doesn't help. This happens if the group's shared budget was what ran out and the admin's Claude Desktop is older than 20.12914.0, which shows such a request as one for the user's own limit. Both users and admins need 20.12914.0 or later, along with a gateway version that supports it, for group budget requests made with **Request more**.